A game developer named Ingrid once told Claude Code to stay away from a folder of huge generated assets by listing patterns in her project config. After an update she goes to add another pattern and cannot work out where those rules are kept anymore.

The old setting was `ignorePatterns`. Claude Code 2.0.35, released November 6, 2025, migrated `ignorePatterns` from project config to deny permissions in the localSettings. The rules moved into Claude Code's permission system, so on 2.0.35 or later Ingrid should look for them among the deny permissions in her local settings, and that is where the new rule belongs too.

If the list is long, the `/permissions` command helps. Claude Code 2.0.67 (December 12, 2025) added search to it, with the `/` keyboard shortcut filtering rules by tool name.